**Q: Can a Claude Code mod message my other session, or one of its own subagents? How do I address them?**

Yes. Call `$.session.send({ to, text })`, which sends plain text and makes the same delivery as the SendMessage tool. The `to` value depends on the recipient:

- For another of your sessions, pass `{ sessionId }`.
- For a subagent of this session or a teammate in its agent team, pass `{ agentId }` with an id from `$.agent.list()`.
- To reply to the sender of a message you received, pass the string address that message came from.

Inside a `command.run` hook where the user typed a session id after the command, the call looks like this:

```javascript
const sent = await $.session.send({ to: { sessionId: e.args }, text: 'Status? One line.' })
```